Release notes for an open-source charting library should draft themselves after each push to GitHub. The maintainer opens Manage -> Webhooks in the Console, hoping to find an address that GitHub can call to launch a Claude Managed Agents session.

That page serves the other direction. Managed Agents webhooks go from Anthropic to you: Anthropic POSTs to your HTTPS endpoint to report session and vault state. They do not cover third-party webhooks that trigger a session.

A GitHub push handler that calls `sessions.create()` is ordinary application code on the maintainer's own server, with no Anthropic-specific wire format. GitHub posts to that server, and the server starts the session.

Managed Agents webhooks can still help afterwards. An endpoint subscribed to `session.status_idled` hears about that state change, and its deliveries are verified with the SDK's `client.beta.webhooks.unwrap()`.